# "We changed one string": what a receipt reader still needs for Claude Haiku 5.5

A developer maintains a Messages API job that reads photographed receipts and draws boxes around the totals. The first commit replaces `claude-haiku-4-5-20251001` with `claude-haiku-5-5`. That string is correct for the Claude API. It looks shorter because the Claude Haiku 5.5 ID is fixed, with no date suffix and no alias beside it, while Claude Haiku 4.5 had a dated ID and the short form `claude-haiku-4-5`.

The request after that commit:

```json
{
  "model": "claude-haiku-5-5",
  "max_tokens": 1024,
  "temperature": 0,
  "messages": [{ "role": "user", "content": "..." }]
}
```

The `temperature` line has to go. Claude Haiku 5.5 requests should carry none of the sampling parameters `temperature`, `top_p` and `top_k`.

The `max_tokens` value was tuned on Claude Haiku 4.5 and needs review. The same text yields approximately 30 percent more tokens on Claude Haiku 5.5, depending on content, so an old limit might cut output short. Receipt photos matter as well: large images count as more visual tokens, the unit for image input, and that raises cost. The developer recounts the prompts on the new model and rebuilds the cost estimate.

The box-drawing step rescales bounding-box coordinates to the original photo. It must use Claude Haiku 5.5's long-edge and visual-token limits. Limits taken from another model can misplace the boxes, and nothing in the response reports an error.

A colleague asks whether these edits also cover an agent hosted on Claude Managed Agents. They do not. This checklist is for Messages API code, and Claude Managed Agents has its own steps for moving an agent to a new model.